**Why did my Python poller for Managed Agents events stay blocked long past two minutes? I set `httpx.Timeout(120)`.**

`httpx.Timeout(120)` is not a cap on total time. It acts as a per-chunk read timeout, and the clock resets every time a byte arrives. The `requests` library behaves the same way with `timeout=(5, 60)`. Neither library has a total wall-clock timeout built in.

When you poll Claude Managed Agents events over raw HTTP, any response that keeps trickling can therefore hold the call open indefinitely. Heartbeats can do it, and so can a wedged chunked-encoding body or a misbehaving proxy. You need a deadline of your own at the loop level, or the SDK's `client.beta.sessions.events.list()`, which handles timeout and retry.